`/plugin-dev:create-plugin`, the guided command in Anthropic's plugin-dev plugin, includes a step in Phase 8 for adding a marketplace entry. The step applies only if the user is publishing the Claude Code plugin. In that case Claude shows the user how to add the plugin to marketplace.json, helps draft the marketplace description, and suggests a category and tags.